The morning after her company added a new integration to its model gateway, Nadia, a QA engineer, finds that Claude Code on Amazon Bedrock rejects its responses. The error begins `Bedrock streaming response has content-type` and names `text/event-stream`.

That value is what Claude Code received in the `Content-Type` header. Amazon Bedrock sends `InvokeModelWithResponseStream` responses as a binary event stream labeled `application/vnd.amazon.eventstream`. When a gateway rewrites the header to another value, Claude Code rejects the response and reports the value it got. `text/event-stream` is the common rewrite, and it comes from an integration that re-emits the stream as server-sent events.

The error message also names a variable, `CLAUDE_CODE_DISABLE_BEDROCK_CONTENT_TYPE_GUARD`. The fix for the error is on the gateway side, so Nadia asks its operators to forward the response body and its `Content-Type` header unmodified.